**Can a Claude Code skill carry its own hooks?**

Yes. The YAML frontmatter at the top of `SKILL.md` has an optional `hooks` field for hook definitions. Its value is a YAML map whose keys are event names, such as `PreToolUse`, with the definitions for each event under its key. Skill hooks support a `once` option and are subject to their own limits.

Keep in mind where the skill will be used. `hooks` is a Claude Code field and isn't one of the six Agent Skills spec fields (`name`, `description`, `license`, `compatibility`, `metadata`, `allowed-tools`). Including it makes a claude.ai upload, a Skills API upload or packaging with `package_skill.py` fail with an error.